**First time touching this codebase. It has the two lines below, and I'm told to point it at the Google managed offering on the global endpoint. What do I write instead?**

```python
from anthropic import AnthropicGoogleCloud

client = AnthropicGoogleCloud()
```

That code builds the Python SDK client for Claude Models on Google Cloud (Anthropic managed), here with no arguments. For Claude Models on Google Cloud (Google managed), import `AnthropicVertex` and give it a project ID and a region:

```python
from anthropic import AnthropicVertex

project_id = "MY_PROJECT_ID"
region = "global"

client = AnthropicVertex(project_id=project_id, region=region)
```

Swap `MY_PROJECT_ID` for the ID of your own Google Cloud project. The value `"global"` is what selects the global endpoint.